A newly hired operations director is setting up Claude in Slack for her company's Claude organization. The Slack admin passes her a code within a minute of generating it, she pastes it into the console, and the console refuses it with "Already connected to a different organization".

This message comes from the pairing step of Claude Tag setup, where a code from `@Claude connect` links a Slack workspace to a Claude organization. It means the Slack workspace is already paired to another Claude organization, often a trial org. It is a different problem from "Claim code is invalid, expired, or already used", which is about the code itself and is fixed by requesting a new one.

Her useful first move is to ask colleagues whether anyone paired the workspace earlier, for example during a trial, and which Claude organization they used.